**Have the Bundle's `capp_` ID. Python call to open one host for Claude Tag, and where's the new rule's ID?**

Create a domain entry with the `allow` action. The Bundle ID goes first, and the new entry's ID comes back as `domain.id`:

```python
client = anthropic.Anthropic()

domain = client.beta.organization.claude_tag.bundles.domains.create(
    "capp_011CZkZjLP1cWxj5EtMmdgbq",
    match={"hosts": ["status.example.com"]},
    action={"type": "allow"},
)

print(domain.id)
```

Because `match` holds only hosts, this entry allows just `GET`, `HEAD`, and `OPTIONS` on port 443. If the channel's environment, the sandbox that Claude works in, already allowed the host, that default can take access away, so list any other method or port you rely on. The call needs an Enterprise Admin API key with `write:claude_tag`; the API is a beta for Claude Enterprise organizations only.